The `tool.call` hook on `Read` in Claude Code's agents-md mod attaches nested `AGENTS.md` files under `claude-md-or-agents-md` and `claude-md-and-agents-md`. For a file under the session's project root, it calls `$.fs.ancestors` with `below: root`, walking only the directories strictly between the root and the file that was read. The `AGENTS.md` files of those directories are attached as `context` after the tool result, whatever their size, framed byte for byte as the engine frames a nested `CLAUDE.md`:

```
Contents of <path>:
```